**Do I need to retune effort when going from Claude Sonnet 5.6 to Claude Opus 5.6? We also name a Sonnet model as our fallback.**

The default doesn't shift: Claude Sonnet 5.6 and Claude Opus 5.6 both default to `medium` effort. Your thinking and tool choice settings carry over as well.

The fallback does need work. Replace any Sonnet model that you name as a fallback, and do the same for any Sonnet model named as an advisor for the advisor tool (beta). Also check the data retention requirement that applies to Claude Opus 5.6. Finally, update your cost estimates, because Claude Opus 5.6 has higher input and output prices than Claude Sonnet 5.6.